Questions such as "what does this cost right now?", "what is the weather today?" or "what is in this database?" depend on information that falls outside a model's training data or lives in a developer's own system. To answer them, Claude needs something to retrieve the data. In the Claude API that job belongs to a tool, an operation made available in the request's `tools` array that Claude can call when the conversation requires it.